Giving every Claude workspace a separate storage bucket is possible on two platforms, Claude Platform and Claude Platform on AWS, where the choice is made workspace by workspace in the Claude Console. If the buckets will be in Google Cloud Storage, Anthropic caps how many buckets and workspaces there can be, so a conversation with the Anthropic account team comes before setup. These terms apply to customer-owned storage in the beta Enterprise Frontier Safeguards program.